**Q: Our test fixtures pass raw Claude responses around, and other objects in the suite also have `.parse()` and `.text`. Which ones get edited for `anthropic` Python 1.x?**

Only values that demonstrably come from a `.with_raw_response.` call. Start at each such call and follow its result through variables, return values and fixtures. Those values get the 1.x handling: `.text` becomes `.text()`, and on async clients `parse()` and `text()` are awaited. A `.parse()` or `.text` on an unrelated object must be left alone.

While tracing, fix the types as well. Any import or annotation of `anthropic._legacy_response.LegacyAPIResponse`, the class that `.with_raw_response` returned in 0.x, becomes `anthropic.APIResponse` for sync clients or `anthropic.AsyncAPIResponse` for async ones.